**Q: What does fine-grained tool calling actually change in the Claude API, and what's the catch?**

Its main effect is to disable JSON validation on the API side. Normally the Anthropic API buffers streamed tool arguments until each top-level key-value pair is complete and has been checked against the tool's schema. With fine-grained tool calling, that step is skipped. Chunks reach you as soon as Claude generates them, there are no buffering delays between top-level keys, and the stream behaves more like traditional streaming.

The catch is critical: since the API no longer validates the arguments, invalid JSON can reach your application, and your own code has to handle it.